A subtitle-generation service treats every failure during environment setup as fatal and pages an engineer. Some of those pages turn out to be for conditions that only needed a pause before another try.

With customer-owned storage in Enterprise Frontier Safeguards (EFS, in beta), which keeps Sealed Safety Data in your own Amazon S3 bucket, two codes mean wait and retry:

- `storage_not_ready`: On Claude Platform, Messages API requests can return this with a 503 error while a workspace's storage change is taking effect. Try again in a minute.
- `authorization_check_unavailable`: An Admin API Create Workspace request with the bucket attached can return this. The workspace wasn't created. Wait the number of seconds in the `Retry-After` header, then send the request again.

Exclude `workspace_created_incomplete` from the retry list, because that code means the workspace exists and the request must not be resent.